**How to screen files in Python before sending them to the Files API**

Several Claude Files API errors can be caught locally. That spares calls against a rate limit of approximately 500 file-related requests per minute, a ceiling that can be raised only by request: contact sales@anthropic.com.

**Step 1: check the name.** A file name must run from 1 to 255 characters. It can't include `<`, `>`, `:`, `"`, `|`, `?`, `*`, `\`, `/`, or Unicode characters 0–31. Breaking either rule yields a 400 error.

```python
FORBIDDEN = set('<>:"|?*\\/')

def valid_name(name: str) -> bool:
    if not 1 <= len(name) <= 255:
        return False
    return not any(c in FORBIDDEN or ord(c) <= 31 for c in name)
```

A name like `q3/summary.pdf` fails on the slash, and `notes 10:30.txt` fails on the colon.

**Step 2: check the size.** Set aside anything over 500 MB, since the API answers such a file with 413. The 1 TB storage limit applies to the whole organization, so a per-file check can't see it; handle the 400 error that signals it has been reached.

**Step 3: record the file's type with its `file_id`.** The Files API is available on every model, and a Messages API request points to an upload by placing its `file_id` in a `document`, `image` or `container_upload` block. The block has to suit the file. Putting an image file in a `document` block, for instance, returns a 400 invalid file type error. Storing the type beside the identifier lets later code choose the matching block without guessing.